**`jwks.type` and the requests Anthropic makes**

`jwks.type` selects how Anthropic obtains the public keys (the JWKS) for an issuer registered with Workload Identity Federation on Claude Platform, and each value produces different network traffic:

- `discovery`: Anthropic fetches the OIDC discovery document, reads `jwks_uri` from it, and then fetches the JWKS from that address.
- `explicit_url`: Anthropic fetches only the JWKS, directly from the `url` you registered.
- `inline`: Anthropic sends no outbound request, because you supplied the keys in the issuer configuration.